**What does `model is not supported` actually mean? I hit it while saving an agent that names a recent model, on self-hosted Claude Managed Agents.**

When `inference.provider` is `anthropic` or `bedrock`, that error appears at save time if the server hasn't found the model. Under these two providers, the server normally finds a model newer than its own release in the provider's model list. Check two causes:

1. **The server can't read the model list.** On `bedrock`, look at the list permissions and `inference.list_models`. On `anthropic`, a gateway in `ANTHROPIC_BASE_URL` might not serve the list. A model entry in the server's settings lets you use the model without the list.
2. **Amazon Bedrock lists the model under another ID.** Map the model ID.

Restart your servers after changing any setting.